During a build that lasts many hours, you may want Claude Fable 5 to compare its progress with the spec on a regular schedule. State that expectation in the prompt instead of leaving it implied. The wording below has the model set up a checking method, repeat it at an interval you choose for `[X]`, and use subagents as the verifiers:

```text
Establish a method for checking your own work at an interval of [X] as you build. Run this every [X interval], verifying your work with subagents against the specification.
```

Anthropic describes this practice as making self-verification explicit in long-run prompts.